Lucas is building a dashboard for a call center's knowledge search. Claude puts the retrieved articles in order of relevance, and Lucas wants a number beside each one so that the order is preserved when rows are exported and sorted elsewhere.

The Python function `rerank_results` in the Claude Cookbook guide "Retrieval augmented generation" (July 2, 2024) supplies such a number. After `claude-haiku-5-5` selects and ranks the documents, a step called reranking, the function attaches a descending `relevance_score` to every result it kept:

```python
for i, result in enumerate(reranked_results):
    result["relevance_score"] = 100 - i
```

The top document scores 100, and each lower rank scores 1 less, so three results receive 100, 99 and 98. The value comes from position alone, and Claude does not produce it. If an exception occurs, the function returns `results[:k]` without reaching this scoring step.